**Q: I'm writing an allowlist of 5-generation Claude models for an agent that relies on batched tool requests. What goes in it?**

Thirteen 5.x models support parallel tool use, in which a single Claude API response can contain several `tool_use` blocks:

- Fable: `claude-fable-5-2`, `claude-fable-5-1`, `claude-fable-5`
- Mythos: `claude-mythos-5-2`, `claude-mythos-5-1`, `claude-mythos-5`
- Opus: `claude-opus-5-6`, `claude-opus-5-5`, `claude-opus-5`
- Sonnet: `claude-sonnet-5-6`, `claude-sonnet-5-5`, `claude-sonnet-5`
- Haiku: `claude-haiku-5-5`

`claude-mythos-preview` supports the feature too, although its ID has no version number. Support doesn't imply identical frequency: Claude Fable 5.1 may issue fewer parallel tool calls than earlier models, most noticeably in long agent loops where the next reads are only implied.